# Worked example: pushing a bundle by hand to a native-USB board

Suppose a developer bypasses `install_apps.py` from the m5-onboard skill (Anthropic's cwc-makers plugin) and copies a MicroPython bundle to a Cardputer-Adv on `/dev/cu.usbmodem1101`. The bundle holds a root `main.py` and an `apps/` folder. The script would send root `*.py` files to `/flash/` and `apps/*.py` files to `/flash/apps/`, which UIFlow's stock launcher scans. It would also set the NVS key `boot_option=2` so that `main.py` replaces UIFlow's launcher, and reboot via `repl_reset`. The manual attempt meets three traps the skill documents.

**The REPL never finishes a block.** The developer sends a `try:`/`except:` block one line at a time, and the REPL accumulates indentation forever. Paste mode fixes this: Ctrl-E, then the whole block, then Ctrl-D to execute. `mpy_repl.py` wraps that sequence.

**The old code keeps running.** To reboot, the developer pulses DTR=False, RTS=True, waits 100ms and sets RTS=False. That hard reset works only on UART-bridge devices. On native-USB ESP32-S3 boards the lines aren't wired to EN/GPIO0, so nothing happens and no error appears, although the files are on disk. `mpy_repl.repl_reset()` works because it sends this through the REPL:

```
machine.reset()
```

**The device boot-loops.** The developer wrote `boot_option` with `set_blob`. UIFlow's startup reads with `nvs.get_str()`, and ESP-IDF tags blob and string entries separately, so the blob-tagged key returns `ESP_ERR_NVS_NOT_FOUND`. The repair is to remove the blob first and then write the value with `set_str`:

```
nvs.erase_key(name)
```